**Why changing only `type` is not enough**

Editing the version string in a computer use `tools` entry and leaving the rest in place produces a definition that the Claude API will not accept. An entry written for `computer_20251124` or `computer_20250124` may carry a tool name, screen dimensions, a display number and a zoom flag. Remove `name`, `display_width_px`, `display_height_px`, `display_number` and `enable_zoom`, because each is rejected rather than ignored by the new toolset. What remains is the `type` value:

```json
{"type": "computer_toolset_20260801"}
```